Prompt fidelity is the first group of checks in the quality checklist of the competitive-analysis skill, found in the Market Researcher plugin of Anthropic's financial-services repository. Claude is told to confirm four things about the deck. Slide titles must match what the user specified, verbatim. Charts must appear where the user said chart, and tables where the user said table. Every competitor, year and data point the user listed must be present. Values and formats must be exactly as specified.